**Q: We run Claude through Amazon Bedrock from Go. Can we count a prompt's tokens there, and what does AWS need from us?**

Token counting on the Bedrock client arrived in version 2.23.0 of the Anthropic Go SDK (2026-12-16). That release made `Messages.CountTokens` and `Beta.Messages.CountTokens` work on a client built with `bedrock.WithConfig` or `bedrock.WithLoadDefaultConfig`. Both methods call Amazon Bedrock's CountTokens API.

On the AWS side, grant two IAM permissions: `bedrock:CountTokens` and `bedrock:InvokeModel`. Token counting requests leave the user profile ID out. At that release, Bedrock counted tokens for some models only, identified by foundation model ID, and it answered 400 for any other model and for a `us.` inference profile ID.